**Getting a remote machine's real fingerprint before trusting it in Claude Desktop**

Checking the host key that Claude Desktop displays for an SSH connection requires the machine's own fingerprint. If another person manages the machine, request it from them. If you manage it and it runs macOS or Linux, read it on the machine, either at the console or through an already trusted connection. Pick the line matching the key type you were shown (Ed25519, ECDSA, or RSA) and run that `ssh-keygen` command:

```
ssh-keygen -lf /etc/ssh/ssh_host_ed25519_key.pub
ssh-keygen -lf /etc/ssh/ssh_host_ecdsa_key.pub
ssh-keygen -lf /etc/ssh/ssh_host_rsa_key.pub
```